**`claude-gateway-db` RDS instance**

`claude-gateway-db` is the Amazon RDS for PostgreSQL instance that serves as the store in the Claude apps gateway AWS example. It runs Postgres 16 on `db.t4g.micro` with allocated storage of 20, a database called `claude_gateway`, and master user `gateway`. A DB subnet group places it in the private subnets, it has no public address, and storage is encrypted. `$PG_VERSION` is 16, `$PGPASS` is a generated password, and `$DB_SG` is the database security group.

```bash
aws rds create-db-instance --db-instance-identifier claude-gateway-db \
  --engine postgres --engine-version "$PG_VERSION" \
  --db-instance-class db.t4g.micro \
  --allocated-storage 20 --db-name claude_gateway \
  --master-username gateway --master-user-password "$PGPASS" \
  --db-subnet-group-name claude-gateway-db \
  --db-parameter-group-name claude-gateway-db \
  --vpc-security-group-ids "$DB_SG" \
  --no-publicly-accessible --storage-encrypted
```

The password argument shows in the process table and audit/EDR logs while this runs.